Socket's MCP server, offered as a plugin in the Claude marketplace, evaluates packages automatically. Its listing names four areas that it checks: vulnerabilities and malware, supply chain risks, code quality and maintenance, and license compliance. MCP stands for Model Context Protocol, the protocol on which the server is built to bring dependency scanning into Claude.